**Scheduled tasks in Claude Cowork**

A scheduled task in Claude Cowork runs work on a recurring date. Create one by asking Claude to set it up or by opening Scheduled in the sidebar. For example, a task on the 1st of each month can run `/competitor-comparison`, a custom skill you saved earlier, to re-read a competitor's public pages, refresh the Excel matrix and draft a summary of what changed. If the task uses a folder on your computer, that computer must be on and awake with the Claude desktop app open.